**Q: How many minutes per ticket should a Claude support chatbot average, and what share of tickets should never reach a person?**

No fixed minute count applies to the first. Average handle time (AHT), the average time the chatbot takes to resolve an inquiry, varies widely with how complex the issues are. The general aim is comparative: the chatbot's AHT should be lower than that of your human agents.

The second is the deflection rate, the percentage of customer inquiries the chatbot handles successfully without human intervention. A typical goal is 70–80 percent, and it also depends on the complexity of the inquiries. Only inquiries that were successfully handled count toward the rate.